Inherited code often carries dated strings. A freelancer taking over a car-rental comparison site finds `files-api-2025-04-14` in the PHP module that uploads rental terms for Claude, and wonders whether new upload code needs it too. It doesn't. That string is the beta header from when the Files API was in beta. The API has since left beta, and current code calls `$client->files` with no beta header.

One condition applies: this needs Anthropic PHP SDK 0.43.0 or later, so the installed version should be checked and upgraded first. The upload then looks like this:

```php
use Anthropic\Core\FileParam;

$file = $client->files->upload(
    file: FileParam::fromResource(fopen('terms.txt', 'r'), contentType: 'text/plain'),
);
```

The older module should be moved off the header as well. While it still sends `files-api-2025-04-14`, it gets `expiresAt` back only for files that have an expiry set.